**Reconcile calls in the advice-handling block**

A reconcile call, in Anthropic's suggested advice-handling block for the Claude API's beta advisor tool (`advisor_20260301`), is how the executor model handles retrieved data that points one way while the stronger advisor model points another. The executor does not silently switch. It surfaces the conflict in one more advisor call:

```text
I found X, you suggest Y, which constraint breaks the tie?
```

The advisor saw that evidence but may have underweighted it, and asking again is cheaper than committing to the wrong branch.